**I gave Claude's extended thinking a `budget_tokens` of 8000 with `max_tokens` at 4000, thinking they were separate pools. Why the 400?**

The Claude API validates the two against each other: `budget_tokens`, the extended thinking budget, must be strictly less than `max_tokens`. Any request where `budget_tokens` >= `max_tokens` fails with a 400 `invalid_request_error`. Raise `max_tokens` above 8000, within the model's limit, or drop the budget below 4000. Check your model as well. On Claude Opus 5.6, Claude Sonnet 5.6, Claude Opus 5.5, Claude Opus 5, Fable 5/5.1/5.2, Opus 4.8 and Opus 4.7, `thinking: {type: "enabled", budget_tokens: N}` is removed, and sending it returns 400. Use `thinking: {type: "adaptive"}` on those models.